An operations analyst prepares monthly reports on how often services fail and how incidents trend. She wants an AI agent to pull that data for her, but she has no reason for it to create or change anything in the incident system. Her company uses Rootly. The Rootly MCP server, available as a connector in the Claude marketplace, has an optional read-only mode, which its listing describes as being "for analytics-focused teams." That mode matches her reporting work. The server also offers two tool profiles, full and slim, a tool profile being the set of tools made available to the agent. Read-only mode is optional, so teams that want agents to manage incidents and alerts can leave it off.